Free cash flow that includes interest expense is wrong in a discounted cash flow valuation, where it should be unlevered. Other known errors in such models are counting the tax shield twice, building the weighted average cost of capital (WACC) from book rather than market values, leaving terminal value undiscounted, and mixing up mid-year and end-of-year discounting periods. All five appear on the DCF bug list used during model-scope audits by `audit-xls`, a skill in the earnings-reviewer plugin of Anthropic's anthropics/financial-services repository.